**Review comments on a draft rollout message for Claude's Microsoft 365 connector**

A colleague drafted four lines for staff on a Team plan who use work accounts. Each line needs a correction.

> "Claude will be able to read all our Teams channels."

For private channels, membership decides. Claude mirrors each person's Microsoft 365 permissions, so it can search a private channel only when that person is a member.

> "Sending mail and posting to Teams work as soon as you sign in."

Those actions are write tools, and two admin steps come first: consent to updated permissions from a Microsoft Entra administrator, and the organization enabling write tools for the account. Staff who connected before write tools, or the Teams write tools, launched should ask the admin for both.

> "Anyone can switch off the confirmation prompts."

On Team and Enterprise plans, Claude asks each time for tools such as sending email or Teams messages. A user can pick Always allow only if the admin allows it and either the admin set that tool to Always allow on or after November 9, 2026, or the organization first added the connector after November 9, 2026. Mention that a past Always allow choice can then take effect right away, and that these exceptions don't apply where HIPAA is enabled.

> "'Automatically approve' mode catches anything risky."

In that mode, write actions can run without asking unless an automated check flags them as risky or the organization requires approval, and the check can miss risky actions. Tell staff who want to approve actions themselves to use Manual, or to set the tool's permission to "Always ask" where that option is available.